Voice matching is an instruction in the deal-sourcing skill of Anthropic's anthropics/financial-services repository. If the user has sent outreach emails before, Claude is told to study them and match their tone and style when drafting emails to founders. To find examples, the skill directs Claude to search Gmail for "sent" emails with keywords like "reaching out", "introduction" and "partnership".